**How a pia-generation run ends: the next-steps decision tree**

Anthropic's claude-for-legal repository on GitHub includes a privacy-legal plugin for in-house privacy counsel. One of its skills, pia-generation, drafts a Privacy Impact Assessment (PIA), a structured record of what data a feature uses, why, for how long, who sees it and what could go wrong. The skill's instructions do not let the output stop at the last line of the assessment. They tell Claude to finish with a next-steps decision tree, built as the `## Outputs` section of the plugin's CLAUDE.md describes.

The tree starts from five default branches:

1. Draft the X
2. Escalate
3. Get more facts
4. Watch and wait
5. Something else

In the skill's words, these branches are "a starting point, not a lock-in." Claude is told to customize the options to whatever the skill has just produced, so the list offered after a given PIA should reflect that PIA and not simply repeat the five defaults.

The skill also settles who acts on the tree: "The tree is the output; the lawyer picks." Claude's assigned job is to lay out the available branches, and the choice among them belongs to the lawyer.

Approval follows the same division of labor. The pia-generation skill does not approve the data processing that it assesses. A human signs the PIA, and the skill's default template reserves a sign-off line for a name and date. Who approves PIAs is recorded in the plugin's configuration at `~/.claude/plugins/config/claude-for-legal/privacy-legal/CLAUDE.md`.